# Worked example: pricing an eight-seat lab on the Claude Team plan for scientists

Consider a hypothetical principal investigator (PI) at a university who wants eight seats on Anthropic's Claude Team plan for scientists, the program under which Anthropic says 10,000 scientists around the world can get Claude at no cost to start.

**Step 1: Qualify.** The PI must be verified first. A verified PI qualifies for a Claude Team subscription plan and can then add the research team, subject to limited availability.

**Step 2: Check the size.** The plan allows 1–25 seats per group, so eight seats fit. A group that needed 30 would be asked to contact Anthropic.

**Step 3: Choose the mix.** Three researchers run long analyses. The PI gives them Premium seats, which include everything in Standard plus 5x more usage (extra usage limits apply) and higher limits for long-running analyses. The other five get free Standard seats.

**Step 4: Monthly cost.** Five Standard seats at $0 and three Premium seats at $15 come to $45 per month. At the regular Premium price of $100 per month, those three seats alone would cost $300.

**Step 5: Annual billing.** Annual billing is $0 per Standard seat and $180 per Premium seat, so the three Premium seats total $540.

**Step 6: Apply the caveats.** These totals exclude applicable tax, and prices may change at Anthropic's discretion. The promotional pricing is for verified research groups and applies for 12 months from sign-up, so the $540 figure describes that period only.